**`content_scan.status` in the Plugins API**

`content_scan.status` reports the state of a Plugin version's content scan. It appears in the Plugin object that the Create Plugin endpoint, `POST /v1/organizations/plugins`, returns. The field takes one of three values: `processing` while a scan runs, `completed` when the scan ran to completion, and `errored` when the scan could not run. The Plugins API serves Claude Enterprise organizations only; Claude Platform (Claude Console) organizations and organizations with HIPAA readiness enabled cannot use it.

```json
"content_scan": {
  "assessment": "warn",
  "reason": "credential_exposure",
  "status": "completed"
}
```